While writing tests for his first server, Samir, a student, wants a complete sample of the reply for a file that is not there. He knows an error is expected but is unsure where the failing address belongs in the message.

The Model Context Protocol (MCP) specification, version 2026-07-28, gives this example of a resource-not-found response, where a resource is data that a server shares under a unique URI:

```json
{
  "jsonrpc": "2.0",
  "id": 5,
  "error": {
    "code": -32602,
    "message": "Resource not found",
    "data": {
      "uri": "file:///nonexistent.txt"
    }
  }
}
```

It is a JSON-RPC error. The `code` is `-32602` (Invalid Params), which servers MUST return when the requested resource does not exist. The `message` reads "Resource not found", and the missing resource's URI sits in `error.data.uri`. Samir models his server's reply on it and has his test check the code and that URI.